**Listing tag keys as a `404` diagnostic for project tags**

Listing your organization's tag keys is the first check when every project tags request (beta) to the Claude Admin API returns `404`. Use the same Admin API key and headers as the failing calls. A `404` on this list call means that the endpoints aren't available to the request, for one of three reasons:

- The beta header `ce-project-tags-2026-10-09` is missing.
- The Admin API key is for a parent organization. Use a key from the organization that holds the projects.
- The organization doesn't have access to project tags.